`API Tester`, `code_review`, `-git-workflow` and `test-` are all invalid identifiers for a Claude Code plugin: the first has capitals and a space, the second an underscore, the third a leading hyphen and the fourth a trailing hyphen. By contrast, `api-tester`, `code-review` and `git-workflow-automation` pass. What separates the two groups is the regular expression that Anthropic's plugin-dev manifest reference supplies for validating the `name` field in `plugin.json`.

```javascript
/^[a-z][a-z0-9]*(-[a-z0-9]+)*$/
```